**When a step in creating a skill may be skipped**

A clear reason why a step does not apply is the only ground for skipping it when Claude builds a skill under the skill-creator guide, which the plugin-dev plugin for Claude Code preserves. Otherwise the steps are taken in their stated order, starting with understanding the skill through concrete examples and then planning its reusable contents. The guide's name for this ordered sequence is the "Skill Creation Process".